Access levels on a doc artifact in Claude control what each teammate can do with a doc that Claude created from a chat. Once the doc is ready to share, the user adds teammates from their organization and picks a level for each person. The range runs from viewing and commenting up to updating and editing the doc. Plan limits apply to what can be shared.